`CreateSession` matters when locking down memory stores on Claude Platform on AWS. A principal holding this AWS IAM action can attach a store to a session with `read_write` access, which is the default, and the agent in that session can then write to the store. This remains possible after denying the four `aws-external-anthropic` actions that block every write route under `/v1/memory_stores`: `CreateMemoryStore`, `UpdateMemoryStore`, `ArchiveMemoryStore` and `DeleteMemoryStore`.